**Who wrote "contact your administrators" under our deny message?**

*Our server's denial text is complete as it stands, yet users see extra wording about contacting admins. I left the custom message field empty, so shouldn't nothing be added?*

Having no custom text doesn't mean nothing is appended. In Claude Enterprise Inference hooks, where your AI security server allows or denies requests before Claude processes them, a built-in default is used when no **Custom blocked prompt message** is configured. That default directs the user to contact their administrators.

You have two ways to change it. Enter your own text of up to 500 characters, or switch the appended message off entirely. With it off, the user sees only the `deny_reason` that your server returned for that request.